A strategy consultant, Owen, needs a broad question investigated from many angles, and his single AI assistant covers only a few. According to Anthropic's article "Building multi-agent systems: When and how to use them," running multiple agents in parallel explores a larger search space than a single agent can cover, which has proven particularly valuable for search and research tasks. The core implementation decomposes a question into independent facets, runs subagents concurrently, then synthesizes the results. The article's Python example shows the three steps:

```python
async def research_topic(query: str) -> dict:
    facets = await lead_agent.decompose_query(query)
    tasks = [
        research_subagent(facet)
        for facet in facets
    ]
    results = await asyncio.gather(*tasks)
    return await lead_agent.synthesize(results)
```

Here `lead_agent` splits the query and combines the findings, and each `research_subagent` has its own context window. Anthropic says the primary benefit is thoroughness, not speed, at the price of higher token usage.